**Can Claude make an animated walkthrough of our product? And does that come with every paid plan?**

Claude Motion is the kind of Claude artifact best for that: an animated explainer, an animated chart or a product walkthrough. It doesn't come with every paid plan, though. Claude Motion is in beta and is available on Team and Enterprise plans. That is narrower than some other named kinds of Claude artifacts, such as Claude Data, which is offered on paid plans generally. If you are on Team or Enterprise, you can ask for Claude Motion in your request, or describe the walkthrough you want and let Claude pick the kind of artifact that fits.